**Is Jackson the only annotation library that the Claude Java SDK honors for structured outputs classes, or are there others?**

There are two families. Jackson Databind annotations handle descriptions and membership: `@JsonClassDescription` and `@JsonPropertyDescription` add descriptions, `@JsonIgnore` excludes a `public` field or getter, and `@JsonProperty` includes a non-`public` one. Swagger Core (OpenAPI 3) supplies `@Schema` and `@ArraySchema` for type-specific constraints.

```java
static class Release {
    @JsonPropertyDescription("The day the version shipped")
    @Schema(format = "date")
    public String shippedOn;
}
```

Here Jackson provides the description and Swagger provides the format, so the two don't collide. If a Jackson annotation and a Swagger annotation both set the same schema field, the Jackson one takes precedence. Local validation in the SDK checks for unsupported constraint keywords but doesn't validate constraint values.